Keeping gradable answers apart from attempts that yielded nothing to grade takes two files in a Claude eval runner. A call that timed out, hit a harness or serving error, or was served by a model other than the one requested gets logged with that failure class (timeout, harness/serving error or served-model mismatch) in a sidecar named `errors.jsonl`. Only attempts with scorable output are written to the main file, `results.jsonl`.